**Configure Third-Party Inference**, on Claude Desktop's **Developer** menu (added by enabling developer mode), opens the configuration window used to point a single machine at Claude for Government. Despite its name, it is the right option for this job. In the left sidebar the administrator clicks **Source**, which is last and dimmed on an unconfigured machine yet still responds, and types the full address, `https://<claude-for-government-host>/gateway-api/user/bootstrap`, into **Bootstrap config URL**. The other fields can stay as they are, since Claude for Government supplies the provider, credentials, and model list after sign-in.